**Accepting or rejecting a connector request from Rust**

Deciding on an organization's connector request means sending a `POST` to `/v1/organizations/connector_requests/{directory_connector_id}` with either `/approve` or `/deny` appended. Whichever outcome is chosen, the Anthropic Rust SDK gives back the same type, `BetaConnectorRequest`. Acceptance goes through `approve(ConnectorRequestApproveParams)` and rejection goes through `deny(ConnectorRequestDenyParams)`. Both live on the beta resource `client.beta().organization().connector_requests()`.

```rust
// params: ConnectorRequestDenyParams; returns BetaConnectorRequest
client.beta().organization().connector_requests().deny(params).await
```